**Q: We'd like Claude to stay out of one particular Slack channel for good. If I disable it and then remove it from Claude Tag, that locks Claude out, doesn't it?**

It doesn't. Removing a channel through the Claude API beta, DELETE `/v1/organizations/claude_tag/slack_channels/{id}`, is not a way to keep Claude out. The removal deletes the channel's stored settings, and the channel's own `enabled: false` is deleted along with the rest. After that the channel inherits its settings again, and Claude's next use of it can set it up anew with a new identifier. The `enabled: false` you set stays on the channel only as long as you do not remove it.